Auto mode in Claude Code 2.1.339 asks the user in more cases, instead of refusing, when its safety check can't run. This applies to actions and to new hosts that sandboxed commands try to reach. The release also removed the one-time question that auto mode asked before its first read outside the working directories. The setting `permissions.blockReadsOutsideWorkingDirectories` still blocks such reads.